The `start` skill, the entry point of the partner-built Zoom plugin for Claude in anthropics/knowledge-work-plugins, governs depth through its third and fourth operating rules. Rule 3 says "Keep the first response architectural and actionable, then go deep." Rule 4 says "Pull in deeper references only when they directly help the current decision or implementation." Detail is thus meant to follow the first response, and deeper Zoom references are conditional on direct usefulness.